**Q: Quick sanity check: I'm seeing a value beginning with `slws_` in the attributes of my `anthropic_beta_claude_tag_bundle_target` data source. That's the Slack workspace, isn't it?**

Yes. In the Anthropic Terraform provider (`anthropics/anthropic`), that data source has a read-only String attribute named `slack_workspace_id`. It holds the identifier of the Slack workspace the Bundle is attached to, and it starts with `slws_`.

The data source represents one Bundle attached to one Slack channel or one Slack workspace. The channel counterpart of this attribute is `slack_channel_id`, which starts with `slch_`. An `slws_` value does not belong in the required `target_id` argument. That argument takes the Bundle Target's identifier, which names the attachment itself, starts with `btgt_`, and is never the identifier of the channel or workspace.